Price benchmarking, the comparison of a buyer's pricing with other transactions, shows up in the names of four tools available for Claude. Each name starts with a different verb: run in `run_price_benchmark`, list in `list_price_benchmarks`, get in `get_price_benchmark`, and create in `create_manual_benchmark_request`. All four come from Tropic, which is listed among the plugins in the Claude marketplace.